**Q: Everyone on my team says to prototype our agent on the cheapest Claude model and only move up if it fails. Is that the recommended order?**

The recommended order is the reverse. The Claude Cookbook guide "Cost Optimization on the Claude API" (August 9, 2026) says to run the agent on Opus or Fable to start. The aim is to keep a high intelligence ceiling and pull other cost levers before giving up any of the agent's overall reasoning capability. Those other levers include prompt caching, input token management, agent-loop efficiency, output token management and the Batch API. Model selection sits near the bottom of the guide's checklist: it is the easiest lever to pull, but it directly constrains the intelligence of your product.